Treating a logged-in person as logged out is an option your authorization server has when Claude's authorization request arrives during sign-up from a connector (signing in with Claude, in beta). The person may then sign in with Claude as someone else. Which account to use is your decision. Log them in to the account you choose and name it on your permission screen, the page where they allow Claude access. Do not store the `sub`, the value you use to find an account for a Claude sign-in, on the account that the browser was already logged in to.